`ant beta:worker poll --on-work` is the `ant` CLI form that polls a Claude Managed Agents self-hosted environment and spawns a script for work items. It does not set `ANTHROPIC_WORK_SECRET`, the per-session credential the container's worker needs, for that script. The work-item JSON arrives on stdin, so the script extracts the secret there and passes it into the container it starts:

```bash
ANTHROPIC_WORK_SECRET="$(jq -r '.secret // empty')"
```

The value belongs only in the sandbox serving that session and must not be logged.